**Claude drew me a chart in chat but nothing moves. How do I get one I can play with?**

Say so in your next message. The diagrams, charts and tools that Claude builds inside its answers, called inline visuals, are often interactive, but sometimes the one you get is static. A short request is enough to change that: "let me adjust this" or "make it interactive." Claude then gives you an interactive version. Interactive visuals can include sliders, draggable points and buttons. This applies on claude.ai on the web and in the desktop apps, where inline visuals are available on all plans during the beta. Mobile doesn't have them yet.